**I assumed server-side conversations meant a different endpoint and a new response format. Is that how Claude's message threads work, and where can I use them?**

No, you keep using the Messages API. Message threads, which store a conversation on the server for a short time so later turns send only new messages, need two additions to a request: the `thread` parameter and the beta header `message-threads-2026-08-12`. What comes back is the usual message, so your response parsing stays as it is.

The feature has beta status on each of these four platforms:

- Claude API
- Claude Platform on AWS
- Claude Models on Google Cloud (Anthropic managed)
- Microsoft Foundry